**Nobody documented what our eval writes out. How do I find the format?** I'd like to know before tuning our Claude-powered code reviewer against it.

You have two routes. Run the eval once and look at what it produces, which also confirms that the command works. Or, if a recent results file is handy, work from that. The `/claude-api hillclimb` flow, which improves a Claude app through repeated eval runs and changes, accepts either at Step 0, where it confirms there's a runnable eval. While you're looking, check that each case carries the full transcript, `model`, `usage` (input, output and cache token counts) and the grade dict, since hill-climbing requires all four per case.